A multiplayer game screens every chat line for abuse before showing it to other players. Any delay is visible in the conversation, and the message volume makes per-token cost matter. The developer needs the quickest and cheapest current Claude model.

Claude Haiku 5.5 leads the lineup on both counts. Prices are input / output per million tokens (MTok):

| Model | Latency | Price / MTok |
| :-- | :-- | :-- |
| Claude Haiku 5.5 | Fastest | From $0.10 / $0.50 |
| Claude Sonnet 5.6 | Fast | $2 / $10 |
| Claude Opus 5.6 | Moderate | $4 / $20 |
| Claude Fable 5.2 | Moderate | $8 / $40 |

The starting price for `claude-haiku-5-5` applies to prompts up to 100,000 tokens. The latency labels are comparative, relative to the current lineup. Actual latency depends on prompt length, output length and thinking effort, so those are the three things for him to examine when tuning response time.